**A 38 percent input token reduction for a project-management agent**

Roughly 38 percent fewer billed input tokens, with task accuracy holding steady, was the outcome of one of Anthropic's internal evaluations. The test was a project-management agent benchmark offering 75 tools, and it ran on an unnamed production Claude model. What changed between the runs was that programmatic tool calling was enabled. With this Claude API feature, Claude writes code that calls tools inside the code execution container, and it requires `code_execution_20260120` or a newer version of the code execution tool.